**No request to Anthropic is needed to add an admin**

An existing administrator who wants to share tenant-level access in Claude for Government has no need to ask Anthropic and no waiting period to plan around. The access applies at once, and the tenant admin view is there for the new person on their next load of the portal. This is how adding someone to the tenant administrator list works: it is self-service.